**Q: My Claude Managed Agents override never mentions skills, only `"tools": []`, so skills can't be why I'm getting a 400. Or can they?**

They can. The check looks at the session's effective `skills`, meaning the list it would actually run with. When an `agent_with_overrides` object omits `skills`, the session inherits them from the agent. Skills require the `read` tool, so clearing `tools` returns 400 whenever that effective list is non-empty, whether it was inherited or set in the override.

If the session doesn't need skills, clear both fields, as in this Python example:

```python
session = client.beta.sessions.create(
    agent={
        "type": "agent_with_overrides",
        "id": agent.id,
        "tools": [],
        "skills": [],
    },
    environment_id=environment_id,
)
```

If it does need skills, don't clear `tools`. Omit the field, or supply a list that still provides `read`.